Deploying agents at scale is the job Anthropic names for Claude Managed Agents, and building tools it lists alongside include code execution, skills and the advisor strategy. Starting May 11, 2026, AWS customers could use all of these, among other tools, with AWS authentication and billing. They reach them through the Claude Platform on AWS.